A Safety Case from Anthropic may list several flagged messages that a team judges differently. Alongside the required finding for the whole case, the response can include one entry per judged message, giving its `item_id`, its `determination` and its `policy_category`. That last value can be a category or `null`, and with `no_violation` it must be `null`. In the beta Safety Cases API, these entries form the optional `verdicts` list.